**What can I actually do with Artifacts through Anthropic's Compliance API?**

There are four operations, all under the path `/v1/compliance/apps/code/artifacts`. List Code Artifacts returns the Artifacts owned by organizations under the parent organization. Download Code Artifact Version Content streams one particular version of an Artifact, while Download Code Artifact Content streams the Artifact's current content. Delete Code Artifact permanently removes an Artifact together with all its versions.

```
GET    /v1/compliance/apps/code/artifacts
GET    /v1/compliance/apps/code/artifacts/{artifact_id}/versions/{version_id}
GET    /v1/compliance/apps/code/artifacts/{artifact_id}/content
DELETE /v1/compliance/apps/code/artifacts/{artifact_id}
```

An Artifact here is a page or site from a Claude product, or a document made from one of Anthropic's built-in Artifact types.